On Claude Platform, the browser use tool is the recommended choice over the computer use tool whenever a task never leaves webpages, for example completing forms, reading page content or working across several tabs. Besides clicking and typing, it lets Claude call member tools (the individual tools inside the toolset) that are aware of the page itself, including `read_page`, `find`, `form_input` and `get_page_text`. With them, Claude can act on element references in addition to pixel coordinates.